**Build it or use it? A guide for developers adding Claude to an app**

Consider a recipe app about to add Claude. For each piece of code the team is tempted to write, Claude Platform may already have an answer.

- **"We need a Swift bridge."** The Apple Foundation Models package, written for Swift, makes Claude available as a language model in Apple's Foundation Models framework.
- **"Our prototype uses the OpenAI SDK."** The OpenAI SDK compatibility layer lets that code call the Claude API. Its purpose is testing and comparing models, so use it for the evaluation stage.
- **"Someone must transcribe handwritten recipe cards."** Send the photos. With vision, Claude reads and analyzes images.
- **"Answers should credit recipes in our index."** Search result content blocks hold your own results with a source and title, and Claude cites them as it would web search results.
- **"We have to repair malformed JSON."** Structured outputs make the response follow your JSON schema. For tool inputs, the Messages API has strict tool use, which enforces the tool's JSON Schema. Typed structured output helpers in the SDKs derive a schema from a type in your code and parse the response back into it.
- **"The backend needs a tool loop."** The Anthropic SDK tool runner runs tools on Claude's call and sends back results. Its compaction helper waits for the turn and its tool calls to finish, then requests a summary of earlier messages.
- **"Remember dietary preferences."** The memory tool keeps files across conversations, and its SDK helpers handle the interface and loop while you supply storage.
- **"Time every call."** SDK middleware runs your code before each request and after each response.